# Questions and answers: running the end-to-end evaluation in the Claude Cookbook RAG guide

The Claude Cookbook guide "Retrieval augmented generation" (July 2, 2024) builds a retrieval augmented generation (RAG) system in Python over the Claude Documentation. The figures here come from its recorded run, which paired Claude 3 Haiku as generator with Claude 3.5 Sonnet as judge. Current models will give different absolute values.

**How long does the test take?** The basic pipeline needed about 5 to 6 seconds for each of 100 questions. A full run may hit rate limits depending on the usage tier, and the end-to-end evaluation can be skipped to conserve tokens.

**What does an early progress line look like?**

```text
Processed 10/100 questions. Current Accuracy: 0.7000
```

Seven of the first ten answers were judged correct.

**What is a typical pass?** One question dealt with PDFs. The reference said that a person can upload PDFs for Claude to summarize, so that long documents can be understood without reading everything, and the generated answer described that same function.

**What is a typical miss?** The pipeline sometimes produced a believable general answer where a specific documented fact was wanted. Its metrics for a classifier were F1 score, consistency, structure, speed and bias/fairness, while the reference called for average cost per classification and 95th percentile response time.

**Can the grading step itself break?** Yes. The judge's verdict is XML, and strict parsing of it can fail. The log shows "XML parsing error: mismatched tag" on a question where the judge's explanation quoted `<thinking>` and `<answer>` literally and left them unclosed.